**Which `hillclimb` levers saved money on tau2-bench retail**

The first tau2-bench retail search with the Claude API skill's `hillclimb` command tried three levers: effort, model and prompt. Lowering effort to `low` and switching from Claude Opus 5 to Claude Sonnet 5 produced the savings, and each mechanism was confirmed. Prompt edits really changed the agent's behavior but brought no durable gain. On this workload, cost per task was set by the number of turns and by the cached prefix re-read on each turn, not by wording.